**Fixing `Model '...' not found` in Claude Code**

The `Model '...' not found` error means Claude Code couldn't confirm that the named model exists. Run `/model` with no argument and pick one of the models available to your account. On the Anthropic API, a model alias such as `sonnet` also works. If you typed a full ID, compare it with your provider's model catalog, since a newly launched model can be available on the Anthropic API before your provider or region offers it.